On-call engineers at a parking garage operator want a page whenever someone alters the private link between Claude and their occupancy server. So far they refresh an admin screen by hand.

For a Claude Enterprise MCP tunnel, the Compliance API, if it is turned on, records changes as activities. Five of them deserve alerts:

```
tunnel_certificate_added
tunnel_certificate_revoked
tunnel_token_minted
tunnel_token_revoked
tunnel_archived
```

The first pair means that a certificate authority (CA), which Anthropic uses to verify the organization's proxy, was added or revoked. The second pair means that a token of either kind, connect or setup, was created or revoked. The last means that a tunnel was archived. Alerts alone aren't enough to rely on. After setup and on a schedule, the engineers should also check the tunnel's CAs by comparing each install's CA fingerprint with **Certificates** on the tunnel's page.